A developer-experience analyst wants to know what colleagues point at when they type `@` in Claude Code, and how often the reference fails. So far she has relied on a survey that few people answer.

Claude Code's OpenTelemetry event `claude_code.at_mention`, logged when an `@`-mention in a prompt is resolved, holds both answers. Its `mention_type` attribute is one of `"file"`, `"directory"`, `"agent"`, `"mcp_resource"`, or `"peer"`. Its `success` attribute is the string `"true"` or `"false"`, showing whether the mention resolved. Grouping by the first and splitting by the second gives her a failure rate per kind of mention. The `"peer"` value means the user mentioned one of their other Claude Code sessions, and it requires Claude Code v2.1.232 or later. Not every mention produces an event, since early exits such as permission denials go unlogged.